**"Bot JID appears but messages not sending"**

"Bot JID appears but messages not sending" describes a Zoom Team Chat bot that has its identifier, the Bot JID, yet cannot send. The Team Chat troubleshooting guide of the Zoom plugin for Claude (anthropics/knowledge-work-plugins) attributes this to a wrong Bot JID format or an environment mismatch. It gives three checks: verify that the format looks like `v1abc123xyz@xmpp.zoom.us`, use the Development Bot JID for testing, and confirm that the Account ID matches the bot's account.